**Q: What should I lock down before calling a Zoom Phone integration done?**

Three measures appear under "Harden security" in `build-zoom-phone-integration`, the Zoom Phone reference skill in the partner-built Zoom plugin in Anthropic's knowledge-work-plugins repository: origin validation, webhook signature validation and least-privilege scopes. Hardening is the seventh and last step of the skill's common lifecycle pattern for a Zoom Phone integration. Two of the skills it chains to within the plugin cover related ground. The webhooks skill handles event delivery and signature validation, and the oauth skill handles OAuth setup and the token lifecycle.